A developer at a fitness coaching company has a plan for a Zoom recorder that describes everything up to the moment the host ends the session. A teammate reviewing it asks where the recordings go afterward and what happens if a save fails. The plan says nothing about either.

This gap appears in the `/build-zoom-bot` skill, part of the partner-built Zoom plugin for Claude in Anthropic's `anthropics/knowledge-work-plugins` repository. One of the three common mistakes it lists for Zoom bot projects is "Forgetting post-meeting storage and retry behavior."

The plan needs two additions. One is post-meeting storage, meaning where captured media or transcripts are kept once the meeting is over. The other is retry behavior, meaning what the system does when a step fails and must be attempted again. The skill's covered areas include storage, post-processing, and event flow design, so the developer can bring both questions to `/build-zoom-bot`.